The first reply from Hana's command-line tool felt sluggish, and she traced the pause to external tool servers that were still connecting. Her tool uses the TypeScript Claude Agent SDK, and those servers are MCP (Model Context Protocol) servers.

Version 0.3.274 added `CLAUDE_CODE_MCP_STARTUP_WAIT_MS`, passed via `env`, to bound the first-turn wait for connecting MCP servers. A value of `0` disables the wait. The same version also stopped the first turn from waiting up to 2 seconds for servers from settings files or plugins whose tools are deferred by tool search. Servers given in `options.mcpServers` were still awaited.

A later exception matters to her. Version 0.3.284 changed the first turn to still wait up to 2 seconds for connecting servers named in `allowedTools` or by an `mcp_tool` hook, even with the variable set to `0`.